**Where do I find the value for `<ORGANIZATION_UUID>` in the EFS key instructions?**

On the organization settings page of the Claude Console, at platform.claude.com/settings/organization. `<ORGANIZATION_UUID>` is a placeholder in `customer-key-setup.md`, the instructions that a platform sends to a customer who will create their own encryption key for Enterprise Frontier Safeguards (EFS) on Claude Platform.

Two details matter. Use the UUID without the `org_` prefix. And take it from the right organization: the one that carries your customers' traffic, not your internal organization. If your company has both, check which organization's settings page you're viewing before you copy. Replace every occurrence of the placeholder, including the one in the file's AWS key policy block.